`beta.messages.create()`, `beta.messages.count_tokens()` and batch request params have no `output_format` parameter in the `anthropic` Python SDK 1.x. The parameter is gone entirely there, so neither a dict nor a class can be passed under that name; `beta.messages.count_tokens()` only ever took the dict form anyway. All three receive a structured-output schema for Claude through `output_config={"format": {...}}`.

```python
client.beta.messages.count_tokens(
    ...,
    output_config={"format": {"type": "json_schema", "schema": Order.model_json_schema()}},
)
```